When reading a telemetry destination (an OpenTelemetry export target) from the Claude API, the value `2026-10-21` in example requests is sent as a string in the `anthropic-version` header. A list of `AnthropicBeta` values can travel with the same request in the `anthropic-beta` header. Neither header is required: the beta Retrieve a Telemetry Destination endpoint, `GET /v1/organizations/telemetry_destinations/{destination_id}`, marks both as optional.